Protected paths keep their safeguards in Claude Code's auto mode, where a classifier model reviews actions instead of you. A write to one goes to the classifier even when an allow rule matches. In two symlink cases you can get a permission prompt. The write can prompt you when the protected path is the file that a symlinked settings file points to, and it prompts you when the symlink check resolves an unprotected requested path to a protected one. Separately, no allow rule approves an `rm` or `rmdir` command that Claude Code recognizes as a critical-path removal.